An onboarding tool at a logistics firm has to ask each new engineer to join the firm's Anthropic organization, then look the request up again later. Deepak, who maintains the tool in Go, wants typed results in place of raw JSON.

Two methods of the beta service `client.Beta.Organization.Invites` in the Anthropic Go SDK fit. `New` creates an organization invite with POST /v1/organizations/invites and takes an `anthropic.BetaOrganizationInviteNewParams` body. `Get` retrieves an existing invite with GET /v1/organizations/invites/{invite_id} and takes the ID as a plain string. With `client` as the SDK client and `ctx` as a `context.Context`:

```go
var body anthropic.BetaOrganizationInviteNewParams // fill in before calling
created, err := client.Beta.Organization.Invites.New(ctx, body)

fetched, err := client.Beta.Organization.Invites.Get(ctx, inviteID)
```

Both calls return `(*anthropic.BetaOrganizationInvite, error)`, so one function in Deepak's tool can display either `created` or `fetched`.